**`claude plugin list`**

`claude plugin list` is a Claude Code shell command that reports on plugins. Session-only plugins and skills-directory plugins (folders under `~/.claude/skills/` with a `.claude-plugin/plugin.json`) are printed in their own sections, each plugin showing either `Status: ✔ loaded` or its load error. For the plugin you're developing to be included, supply `--plugin-dir` and its path ahead of `plugin list`:

```bash
claude --plugin-dir ./my-first-plugin plugin list
```